**Host allow settings on a self-hosted Claude Managed Agents server**

Host allow settings come before an agent's use of MCP servers and Git repositories on a self-hosted Claude Managed Agents server:

* **MCP server:** add its host to the allowlist for MCP servers.
* **OAuth credentials for an MCP server:** add the token endpoint's host as well.
* **Git repository:** allow the Git host in the server's settings.

The example agent in the hosted GitHub guide needs more than the Git host. It also requires `api.githubcopilot.com` on the allowlist for MCP servers.